**Q: Our overnight migration agent is the toughest thing we run on Claude Fable 5.2. Does "toughest" alone justify `xhigh`?**

Difficulty makes it a candidate, but you still need a measurement. The `xhigh` effort level on Claude Fable 5.2 is intended for your hardest long-running coding and agentic work, and only where you have measured a gain.

The reason for caution is the trade-off Anthropic saw on its internal coding evaluations: `xhigh` raised scores slightly and used many more tokens. Run the migration at `high`, which is the Claude API default and suits long unattended runs, then run it at `xhigh` and compare results on your evals. Keep `xhigh` only if the improvement actually shows up.